`marketing-monday`, the weekly growth briefing skill in Anthropic's Small Business plugin, ends its brief with exactly three actions ranked by size of impact, not by ease. Every action states what to do, the number from the brief that justifies it, and roughly what it is worth. When the honest answer is that nothing needs to change, the skill says to report that, because "A brief that manufactures three actions every week trains the owner to ignore all of them."